A Bedrock project is the container that isolates one end customer when a platform offers Enterprise Frontier Safeguards (EFS) on Amazon Bedrock. A platform here means a company that serves Claude to its own customers, called end customers. Each end customer who uses EFS gets a separate project in the platform's AWS account, linked to a user profile. The project is only required for EFS: end customers who don't use EFS don't need one.